**Retrieve, Update and Delete a Memory (Claude API beta)**

Retrieve a Memory, Update a Memory and Delete a Memory are three operations in the Claude API beta reference that act on one memory inside a memory store. They use GET, POST and DELETE respectively, on a shared path that holds both `memory_store_id` and `memory_id`.

```
GET /anthropic/v1/memory_stores/{memory_store_id}/memories/{memory_id}
POST /anthropic/v1/memory_stores/{memory_store_id}/memories/{memory_id}
DELETE /anthropic/v1/memory_stores/{memory_store_id}/memories/{memory_id}
```